On the floor of a cabinet shop, the foreman sometimes halts the cut-list agent midway because a customer changed a measurement. The app's developer is sketching two code paths, one for "stopped by a person" and another for "finished normally."

One path is enough in Claude Managed Agents, which is in beta. A session reports that the agent is waiting through the `session.status_idle` event, and a `stop_reason.type` of `end_turn` covers both situations: the agent finished its turn, or you interrupted it. Either way, new work goes in as a `user.message` event, the same type that gave the session its first task. With the Python SDK:

```python
client.beta.sessions.events.send(
    session.id,
    events=[
        {
            "type": "user.message",
            "content": [
                {"type": "text", "text": "Redo the cut list with 30-inch doors"},
            ],
        },
    ],
)
```